**Halfway through paging Claude cost analytics, I got HTTP 410. Should I retry that page?**

Go back to the first page. In the Usage and Cost Analytics API (beta), which covers `/v1/organizations/analytics/usage` and `/v1/organizations/analytics/cost`, a 410 means your cursor expired. The cursor is the `next_page` value that marks your position in the results, and it expired because the data was refreshed while you were reading.

With curl, resend the original request without the `page` parameter and work forward again. Automatic paging doesn't shield you from this: an SDK iterator can surface the same 410, and the remedy is identical. Handle the error in your code and begin a new listing from the start.